**On shutdown, must I make one more API request to tell Claude the async call was cancelled? I always thought cleanup meant a round trip.**

No request is needed when you've stopped work on the conversation. Put the `failed` result for the async tool call into your copy of `messages` and leave it there. It takes effect the next time you send that conversation to the Claude API.

The case differs if the conversation carries on and you want to end only one call, for example when the user cancels a build but keeps chatting. Then include the `failed` result in your next request. In both cases, the result only informs Claude, so stop the underlying work in your own code.